**Tracking which Claude API requests a customer paid for**

Inspecting a response won't reveal the payer under Linked billing, in beta on Claude Platform: whether you or the customer's Claude organization covered the request, the Claude API doesn't say. To know later which requests went on the customer's bill, keep that record yourself at the time of sending. The requests to write to your logs are those whose `billing_policy` has `bill_to: "user_profile"`.